**Sending 60 tool definitions to use 2 or 3**

An AI agent with 60 tools normally includes the definition of each one in every request to Claude. That is wasteful when a typical request calls for only 2 or 3 of them. A leaner pattern lets Claude fetch definitions at the moment it needs them. When the time comes to open an issue about a payments bug, for instance, Claude looks up the GitHub tools, and those definitions alone join what it reads. This on-demand lookup is what tool search provides.